Calling the Claude API from a program written in Python, TypeScript or C# can be done through a library that Anthropic supplies for that language, and other languages have libraries too. A developer who wants reference material for one of them, after getting a first request to work, should look under the name these libraries share on Claude Platform: Client SDKs.